**Q: If I paste a link to a picture, what `media_type` does Claude expect alongside it? And do I encode the link somehow?**

You supply neither. In the Claude API, an image hosted on the web uses a URL source, which has just two fields: `"type": "url"` and `url`. Base64 encoding and `media_type` belong to the other form, where image data is sent inline. The link goes in an image block's `source`, followed by a text block holding your request. In the Python SDK:

```python
import anthropic

client = anthropic.Anthropic()
response = client.messages.create(
    model="claude-opus-5-6",
    max_tokens=16000,
    messages=[{
        "role": "user",
        "content": [
            {"type": "image",
             "source": {"type": "url", "url": "https://example.com/image.png"}},
            {"type": "text", "text": "Describe this image"},
        ],
    }],
)
```